**I run a small agile team and I'm looking at the Zoho Sprints connector for Claude. A colleague told me it only deals with sprints themselves, so projects and people are out of its reach. Is that true?**

No, your colleague has the scope too narrow. According to its listing in the Claude marketplace, the Zoho Sprints MCP connector can work with projects, sprints, work items, users and related project data. Sprints are just one of those five kinds of data, and both of the things you were told were excluded, projects and users, are named explicitly. The listing presents the connector as a way for AI assistants to manage agile projects, sprints and development workflows through natural language.